**Checking a three-entry `fallbacks` list for Claude Opus 5.6 by hand**

A request on Claude Platform can carry a `fallbacks` list, which names models that may take over when the requested model declines. Each entry has to be a permitted fallback model of the requested model. The same requirement applies to a retry that redeems fallback credit from a refusal. A retry without a credit token is free to target any model.

The Claude Opus family allows these pairings:

| Requested model | Permitted fallback models |
| --- | --- |
| Claude Opus 5.6 | `claude-opus-5-5`, `claude-opus-5`, `claude-opus-4-8` |
| Claude Opus 5.5 | `claude-opus-5`, `claude-opus-4-8` |
| Claude Opus 5 | `claude-opus-4-8` |

Suppose that a request names Claude Opus 5.6 and lists `claude-opus-4-8`, then `claude-opus-5-5`, then `claude-sonnet-5`.

1. `claude-opus-4-8` is in the Claude Opus 5.6 row, so it passes.
2. `claude-opus-5-5` passes too. The entry before it plays no part, because every entry is tested against the requested model's row.
3. `claude-sonnet-5` isn't in the Claude Opus 5.6 row, so it isn't permitted and has to come out.

Access is a second test. If you can't access `claude-opus-5-5`, it counts as not permitted even though the row names it.

The check can also run in code against live data. On the Claude API, Claude Platform on AWS, and Claude Models on Google Cloud (Anthropic managed), the Models API returns the list in `allowed_fallback_models`, which is `beta_model_info.allowed_fallback_models` on `beta/models`. Send a `server-side-fallback` beta on that lookup, since the field is left out when the request carries only a `fallback-credit` beta.